**Merging a wiki, a help center and a PDF archive into one RAG app**

When a RAG (Retrieval-Augmented Generation) application pulls from several stores, each may label documents its own way: full URLs from one, internal identifiers from another, titles that no longer match the text. Before passing this material to the Claude API, the application should settle on a single source format, make sure every title truly reflects its content, and keep the formatting uniform. These are the consistency practices recommended for `search_result` blocks, whose `source` and `title` values reappear in the citations.